An administrator at a dental supply distributor assumes one click on an archive button will shut the door on every key issued for Claude's link to the order system. For an MCP tunnel in Claude Enterprise, archiving cuts off the tunnel's clusters and hosts for good, yet the tokens are left unrevoked.

The order therefore matters. After the connectors are removed and the stack is stopped, an Owner or Primary Owner opens the tunnel's page from **Organization settings > Tunnels** in claude.ai (`https://claude.ai/admin-settings/tunnels`). In both the **Connect tokens** and **Setup tokens** lists, the Owner opens each token's three-dot menu and chooses **Revoke**. Then the Owner uses the three-dot menu at the top of the page and chooses **Archive**. There is no undo for archiving, so the Owner should confirm it is the right tunnel.